**Q: There seem to be two ways for the MCP tunnel Helm chart to authenticate with Anthropic. Which should I pick, and what does it automate?**

Pick programmatic access. It is the recommended way for the Anthropic Helm chart for MCP tunnels (research preview on Claude Platform) to authenticate to the Tunnels API, and you never handle a secret by hand.

The chart's setup component does the work:

1. It exchanges the cluster's projected ServiceAccount token through your Workload Identity Federation rule.
2. It fetches the tunnel token.
3. It generates a certificate authority (CA) and a server certificate.
4. It registers the CA with Anthropic.
5. It stores everything in a Kubernetes Secret.

Your part is supplying a federation rule scoped to `workspace:manage_tunnels`.